A product manager's team brainstormed on a whiteboard-style board in Padlet, and he wonders whether he can work on it through Claude as he does with the team's other boards.

The format decides the answer. Padlet's whiteboard format is called Sandbox, and the Padlet connector for Claude does not yet fully support it. The connector works with Padlet's other board formats.

If the brainstorm is a Sandbox, he should not count on the connector handling it completely. His remaining padlets, the collaborative boards made in other formats, are the ones the connector works with. When he sets up a future session that he plans to manage in conversation, a format other than Sandbox avoids the gap. Freeform is one such format, and the connector can draw connections between posts there.